"Confirm Required Credentials," step 2 of the Video SDK Linux 5-Minute Preflight Runbook in the Zoom plugin of Anthropic's knowledge-work-plugins repository, lists three things a Zoom Video SDK app on Linux needs:

- Video SDK app credentials, meaning the SDK Key/Secret, stored server-side.
- A session JWT (JSON Web Token) generated by the backend.
- The session fields `sessionName`, `userName` and role type, resolved before join.